Mei works in product marketing for an invoicing app. Sales lost two deals over payment reminders, and she needs a written comparison by Thursday. She is unsure whether to study one rival in depth or look at how several rivals handle reminders.

Either angle works with `/competitive-brief`, a skill in the Product Management plugin for Claude Cowork. The skill creates a competitive analysis brief for one or more competitors, or for a feature area. Mei adds the Product Management plugin, opens `/competitive-brief` in Claude, and names either the competitors she wants covered or the feature area, in her case payment reminders. The plugin's market-analysis skills come already structured to build a matrix and score gaps. Where an admin manages plugins and this one isn't available yet, Mei can skip it and ask for a competitive teardown in an ordinary prompt.